# How to import a zip file from another computer in Claude Desktop for Claude for Government

These steps bring a Claude Desktop export zip file onto a new computer. Your organization must allow the move, both computers need Claude Desktop 6.6395.0 or later on the same operating system, and you must be signed in to the same tenant (your agency's Claude for Government deployment) on both.

Existing data is safe during this import, which adds to what the new computer has and replaces nothing. If a skill, plugin, local MCP server, or memory note with the same name is already there, that item stays as it is.

1. Open **Settings**, go to the **Import & export** page, and start an import.
2. Choose the file. In organizations that also have the web app import, which copies data from Claude for Government Web, the dialog opens on **Choose where to import from**. Find the **From another computer** row and click **Choose file…**.
3. Tell Claude Desktop whose export it is. Click **Import as my own** for a file that you exported yourself. The other option, **Import sessions only**, is meant for a file that someone else made.
4. Resolve projects that came from the web app. If the web app import already brought some of the zip file's projects to this computer, another dialog lists them after you click **Import as my own**. Click **Merge into existing** so that each project appears once. You give one answer, and it applies to every project in the list.

After that merge, look inside each project's folder. Wherever a file or the instructions differ between the two copies, Claude Desktop puts the zip file's version in a folder named `From the imported file`.